Dmitri leads six engineers across four codebases, and each person has set up Claude Code, Anthropic's agentic coding tool, in a different way. He would like everyone to have the same shortcuts and helpers no matter which project they open, without copying setup by hand.

Claude Code plugins are built for this. The plugins README in the anthropics/claude-code repository describes them as extensions that enhance Claude Code with four kinds of additions: custom slash commands, specialized agents, hooks and MCP servers. A plugin can be shared across projects and across teams, and the README names consistent tooling and workflows as the result. Dmitri can gather his team's commands and agents into one plugin and have each engineer install it, either with the `/plugin` command from a marketplace or through a project's `.claude/settings.json`.